The row-level `starting_at` and `ending_at` fields from `GET /v1/organizations/analytics/user_usage_report`, a legacy Claude Enterprise report that requires the `read:analytics` scope, mark the row's UTC time bucket as RFC 3339 timestamps. `starting_at` is inclusive. `ending_at` is exclusive and equals `starting_at` plus one `bucket_width`. Both are null unless the request sets `bucket_width`. When it is not set, each row aggregates the requested range, with `starting_at` and `ending_at` each rounded down to the hour.

```bash
curl -G https://api.anthropic.com/v1/organizations/analytics/user_usage_report \
    -H "Authorization: Bearer $ANTHROPIC_API_KEY" \
    -d 'starting_at=2026-09-01T00:00:00Z' \
    -d 'ending_at=2026-09-08T00:00:00Z' \
    -d 'bucket_width=1d'
```